**`/cd` and plugin MCP servers (Claude Code v2.1.246 or later)**

`/cd` moves a Claude Code session to another directory, and on v2.1.246 or later it also updates which plugin-provided Model Context Protocol (MCP) servers are connected. Claude Code connects the servers of plugins that the new directory's settings enable. Plugins that still need an install are skipped. Servers that belong to plugins no longer enabled after the move are disconnected.